`guzzlehttp/guzzle` is installed alongside `anthropic-ai/sdk` when Anthropic's official PHP SDK is added to a project, and a single Composer command covers both. Once the packages are in place, `Anthropic\Client` can be constructed with an empty argument list. It reads `ANTHROPIC_API_KEY` from the environment, or uses another configured credential such as an `ant auth login` profile.

```bash
composer require "anthropic-ai/sdk" "guzzlehttp/guzzle"
```

```php
use Anthropic\Client;

$client = new Client();
```